Halfway through creating a new secret for a pet-adoption site's profile writer, the developer has to decide how far it should reach. The wider option looks handy in case the site grows, although the writer calls Claude from a single workspace today.

She is replacing a legacy workspace key, which works only in the workspace where it was created. A personal or service account key is scoped either to one workspace or to the organization, and a replacement should be scoped to the old key's workspace. Requests can then leave out the `anthropic-workspace-id` header.

One exception applies: an integration that needs more than one workspace. A key scoped to the organization works in several, and each Claude API request must then name a workspace in `anthropic-workspace-id`. The profile writer needs just one, so she scopes the new key to the workspace that the old key used.